Authenticating a shell request that updates an API key in the Claude API is done with the header `Authorization: Bearer $ANTHROPIC_API_KEY`. The key to modify goes in the URL as `$API_KEY_ID`, and `-d '{}'` supplies an empty JSON body, where the optional `name` and `status` parameters would otherwise go. Together with the `Content-Type` and `anthropic-version` headers, these pieces form the example curl call for Update API Key.

```bash
curl https://api.anthropic.com/v1/organizations/api_keys/$API_KEY_ID \
    -H 'Content-Type: application/json' \
    -H 'anthropic-version: 2026-10-21' \
    -H "Authorization: Bearer $ANTHROPIC_API_KEY" \
    -d '{}'
```